**Q: I'm briefing two teams tomorrow, one on the Messages API and one on Claude Managed Agents. What does each need to know about wiring up an advisor?**

Both can use the beta advisor, where the working model consults another model for strategic guidance, but the setup and the output differ.

Tell the Messages API team that the advisor is a tool. They add a definition of type `advisor_20260301` to the request's `tools`, and the advice comes back as `advisor_tool_result` blocks in the response.

Tell the Managed Agents team that the advisor is an agent setting. They put `"advisor": {"type": "enabled", "model": ...}` in the agent's `multiagent` block, and the advice is emitted as thread events on the session's event stream. Each team therefore reads the advice from a different place.